Kwame's logs disagree with his users. His real-estate listing service has a remote MCP server, and the logs show a credential issued successfully after 12 seconds, yet the agent who was connecting from Claude saw the sign-in fail.

Both accounts are accurate, because Claude enforces response-time limits on OAuth endpoints:

* It waits up to 10 seconds for a response from discovery, registration, and token endpoints.
* It waits up to 30 seconds for refresh token requests.

If no response arrives within the window, Claude treats the flow as a failure, even if the server eventually completes the request. Kwame's 12-second initial code exchange missed the 10-second limit, so his later success didn't count. The longer 30-second allowance applies only to refreshes. He needs to bring response times well under these limits, which apply across claude.ai, Claude Desktop, Claude mobile, Claude Code, and Cowork.